**Q: Did IDC and Anthropic announce something together in late 2026? What was it?**

Yes. In an article dated October 28, 2026, Anthropic announced that IDC Research (IDC) had worked with it to bring IDC Quanta, IDC's technology intelligence platform, into Claude. The integration was available to IDC customers that same day. The announcement had a second part: IDC had also rolled Claude out across its own company, where teams were using it every day. Anthropic's article describes IDC as a global leader in technology intelligence for more than 60 years. The news therefore covered both a product for IDC's customers and IDC's internal adoption of Claude.